### Warn or fail on a model mismatch?

**Asker:** My eval runner compares the `model` in each Claude API response with the one I requested. On a mismatch I print a warning and keep the score. Good enough?

**Answer:** A warning is too soft; the attempt should fail loudly. The single exception is documented alias-to-snapshot resolution, where the alias you sent resolves to its specific snapshot. Any other difference, such as one from a provider fallback or a capacity reroute, means the score came from the wrong model and measures nothing. Silent substitution may not surface anywhere else, so add one more check: where the provider exposes usage or billing records, compare the eval's aggregate against them once.